# Postmortem exercise: a Go service moved from Claude Opus 4.5 by changing one string

In this hypothetical case, a team changed the model ID in its Go Messages API client from Claude Opus 4.5 to `claude-opus-5-6` and left the rest alone.

**First failure.** Requests came back with a 400 error:

```text
"thinking.type.enabled" is not supported for this model. Use "thinking.type.adaptive" and "output_config.effort" to control thinking behavior.
```

That message means the request carries a thinking budget, a token allowance for reasoning that code written for Claude Opus 4.6, 4.5 or 4.1 may set.

**Slow search.** An engineer searched the repository for `budget_tokens` and found nothing. The Go SDK, like the C# SDK, spells the field `BudgetTokens`, inside `Thinking`; Java and PHP use `budgetTokens`. The output limit is likewise `MaxTokens` in Go and C#, and `maxTokens` in Java and PHP.

**Wrong turn.** Someone proposed a table mapping each old budget to an effort level, the setting that controls how much Claude Opus 5.6 thinks. The team dropped the idea, because budget values shouldn't be translated. It set the thinking type to `"adaptive"`, began at `medium`, and compared several of `low`, `medium`, `high`, `xhigh` and `max` on its own tasks.

**Second failure.** Requests succeeded, but the reasoning pane was blank. Claude Opus 4.5, like Opus 4.6 and 4.1, summarizes its reasoning by default when thinking is on. Claude Opus 5.6 returns empty `thinking` blocks unless summaries are requested. The fix was this thinking object, shown as JSON:

```json
{ "type": "adaptive", "display": "summarized" }
```

In Go and C# that second field is `Display`, and in Ruby it is `display_`.